**Frontend, backend or integration: three sets of checks compared**

The Debugging Guide for Autonomous Development, a prompt in the archived repository anthropics/riv2025-long-horizon-coding-agent-demo, sorts bugs by where they occur. The sorting takes place during root cause analysis, which has three parts. The agent first reproduces the issue consistently and documents the exact steps in `claude-progress.txt`. It then isolates the problem domain: frontend, backend or integration, the specific component or file, and the last working state according to `git log --oneline`. Finally, it traces the data flow with console.log calls at input, processing and output.

Each domain has two symptoms and its own checks.

| Domain | Symptom | What the guide advises |
|---|---|---|
| Frontend | Component not rendering | Log the component's props and its current state |
| Frontend | State not updating | Check whether new objects are created or existing ones mutated, verify useEffect dependencies, look for missing state setters |
| Backend | API not responding | Log `req.method`, `req.url`, `req.body` and `req.headers` |
| Backend | Database operations failing | Log queries before execution, check connection status, verify that data types match the schema |
| Integration | Frontend can't reach backend | Check CORS configuration, verify the frontend and backend ports, test the endpoint with curl first, read the exact error in the Network tab |
| Integration | Data not displaying | Log the API response in the frontend, check that the data structure matches expectations, verify that async operations complete |

Logging appears in all three domains, but its subject changes: props and state on the frontend, the incoming request or the query on the backend, and the API response when the two sides meet.